**Starting over after a refusal that followed tool work**

Suppose a Claude request runs server tools, gets refused, and returns a fallback credit token (beta) that must continue the response. A retry that omits the partial output starts from scratch. If the retry is served anyway, the tools execute and are charged a second time, which is what `best_effort` mode allows. A 400 rejection instead is the behavior of `strict` mode. Putting the refused `content` into the retry within 5 minutes resolves the case, whose reason is `continuation_only`.